Does extra room to write make an agent worse? A developer of a smart-thermostat firmware agent asks this after seeing that Claude Opus 5.5 scored lower with the largest reply limit in Anthropic's tests, and considers shrinking the limit sharply.

The figures come from Anthropic's output-cap benchmark of about 130 internal repository tasks, run on September 19, 2026, with Claude Opus 5.5 at its default effort, `medium`. The output cap is the most tokens one turn may produce. The model solved 57.6% at 16,384 tokens (the average of two runs), 75.6% at 64,000 and 68.9% at 128,000. The last two are single runs, and no attempt was cut off in either, so the cap does not explain their difference. Cutoffs did happen at 16,384, where the cap ended 66 attempts. The developer has no evidence that 128,000 harms quality and has good reason to avoid 16,384.